**`inference_geo`: two values and an unset state**

`inference_geo`, which lives in the `model` object of a Claude Managed Agents agent and pins the geography serving model requests, takes exactly two values: `"us"` and `"global"`. Leaving it out is a third state, meaning the agent has no pin. In that state each model request uses the workspace's default inference geo as it stands at the moment the request is served.

```json
{"id": "claude-opus-5-6", "inference_geo": "us"}
{"id": "claude-opus-5-6", "inference_geo": "global"}
{"id": "claude-opus-5-6"}
```